The support writer for a household budgeting app is updating the onboarding guide. An engineer tells her that the next release will renew identity tokens in the background for people who log in with Claude, and she asks whether customers will see anything different.

They will. Background renewal in Sign in with Claude (beta) relies on a refresh token, which the app requests by adding `offline_access` to the `scope` of its authorization request. With that value in the scope, the approval page that `auth.claude.com` shows also asks the user to let the app keep this access without signing in again. Her guide should describe that extra request.

The scope value is one half of the setup. The other half is **Offline access**, which must be turned on in the app's **Permissions** tab. Because this is a Beta Service, endpoints, parameters and behavior can change.